So that sizing and pricing decisions rest on a team's own numbers, portfolio managers and private-markets deal partners (those who lead transactions) can give Claude three kinds of work: ordering the morning news by exposure, fielding questions on positions and portfolio companies, and running scenarios inside the analyst's model. Anthropic describes this arrangement as Claude serving as chief of staff for the book or portfolio, in the front-office chapter on portfolio management and deals of its guide "The AI Investment Firm."